**Decision guide: which Zoom Custom UI callback handles this situation?**

An app built on the Zoom Windows Meeting SDK in Custom UI mode receives events through listener callbacks. The answers below come from the partner-built Zoom plugin's Virtual Method Implementation Guide (anthropics/knowledge-work-plugins), written for SDK v6.7.2.26830.

**Was the video container resized?** Use `onLayoutNotification` in `ICustomizedVideoContainerEvent`. Recompute the positions there and lay out the video elements again.

**Do you need mouse or keyboard input from the video area?** The same interface has `onWindowMsgNotification`, which forwards window messages from the SDK's child HWND, its child window handle.

**Did a video subscription fail for an element?** Look at `onSubscribeUserFail`, also in `ICustomizedVideoContainerEvent`. Its `fail_reason` parameter is a `ZoomSDKVideoSubscribeFailReason`, whose values are:

- `ViewOnly`
- `NotInMeeting`
- `HasSubscribe1080POr720`
- `HasSubscribeTwo720P`
- `HasSubscribeExceededLimit`
- `TooFrequentCall`

**Has a share source changed, or has sharing closed?** Handle `onSharingSourceNotification` in `ICustomizedShareRenderEvent` and branch on `nShareSourceID`. When the value is 0, sharing has stopped and the app should call `Hide()`. When it is a new ID, the app should call `SetShareSourceID(nShareSourceID)` and `Show()`.

**Did the meeting end while your app still held container pointers?** The callbacks of `ICustomizedUIMgrEvent`, such as `onVideoContainerDestroyed`, fire when the SDK destroys containers on its own, and a meeting ending is the guide's example. Setting your pointers to null in those callbacks is mandatory, because they would otherwise become dangling references.